**`jq '.total_cost_usd'` gives me nothing in my Claude Code status line. Isn't the JSON flat?**

No. The JSON that Claude Code sends to a status line command on stdin groups related values into nested objects, so the path you need is `.cost.total_cost_usd`. That value is an estimate of the session cost and may differ from your actual bill.

Three of the groups look like this:

- `model`: `id` and `display_name`, for example `"claude-opus-5-5"` and `"Opus"`
- `workspace`: `current_dir`, `project_dir`, `added_dirs`, `git_worktree` and `repo`, which in turn holds `host`, `owner` and `name`
- `cost`: `total_cost_usd`, `total_duration_ms`, `total_api_duration_ms`, `total_lines_added` and `total_lines_removed`

Within `workspace`, both `git_worktree` and `repo` can be absent.

```bash
jq -r '.cost.total_cost_usd'
```